**Claude Opus 4.8 rarely delegates to subagents in my coding harness. Is that fixed behavior?**

No. Claude Opus 4.8 tends to spawn fewer subagents (helper agents that it hands parts of a task to) by default, but prompting can steer this. Give it explicit guidance on when subagents are desirable. A toy example for coding:

```text
Do not spawn a subagent for work you can complete directly in a single response (e.g. refactoring a function you can already see).

Spawn multiple subagents in the same turn when fanning out across items or reading multiple files.
```

This snippet covers both directions: small, visible work stays with the main model, while fan-out across items and multi-file reading go to several subagents launched in one turn.